**Can I read the new tag value straight from the Activity Feed event and skip the extra calls?**

No. The Compliance API's `claude_chat_tags_updated` activity, which Claude Enterprise organizations read to follow tag changes on chats, contains only the IDs of the tag keys that changed. Those IDs start with `tkey_`. The activity never includes a key's text (such as `cost_code`) or a value (such as `CC-4410`).

To turn a `tkey_` ID into text, get the tag key by its ID. That call needs a different credential from your chat calls: an Enterprise Admin API key with the `read:project_tags` scope. For current values, use the `tags` object that List chats and Get chat messages return, which you call with a Compliance Access Key.